Two approval gates apply when Anthropic's Claude for Financial Advisors plugin prepares an alternative-investments brief: the format conversion at the end and the /compliance recommendation. Permission to begin is not among them. After the advisor has identified the client and the level of entity (the "grain", for example a trust or a whole household), Claude's instruction is to describe its steps and go ahead instead of asking "should I start?". This guidance is written into the alts-brief skill.